By the end of an outage investigation, a telecom log-analysis agent written in Python has an enormous conversation. Each follow-up fails with a 404, the full resend succeeds, and the very next follow-up fails again.

The agent uses message threads, a Claude API beta (header `message-threads-2026-08-12`) that stores the conversation so continue requests carry only new messages. A 404 right after a replay (a new create request with the full history) suggests that the API might be unable to store this conversation, for example because it is very large. The remedy is to send the conversation without the `thread` field.

The SDK thread helper does this when it is created with `unsupported_request_behavior` set to `continue_unthreaded`. Without that setting it replays on every turn. With async tools, a `tool_result` with `status: "running"` can also repeat the error, so a repeat doesn't always mean storage failed.